# Annotated Code: A Send Guard for a Capped Managed Agents Session (Python)

A Claude Managed Agents session that reaches the cap of its budget goes idle with `stop_reason: budget_reached`. In that state it accepts only *settle events*, and anything that starts new work fails. The wrapper below catches the mistake before a request is made. The caller sets `at_cap` once the session has reported `budget_reached`.

```python
SETTLE_EVENTS = {
    "user.tool_confirmation",
    "user.tool_result",
    "user.custom_tool_result",
    "user.interrupt",
}

def guarded_send(client, session_id, events, at_cap):
    if at_cap:
        blocked = [e["type"] for e in events if e["type"] not in SETTLE_EVENTS]
        if blocked:
            raise RuntimeError(f"Update the budget first; blocked: {blocked}")
    return client.beta.sessions.events.send(session_id, events=events)
```

**The set.** These four types are the complete list accepted at the cap. Acceptance is all that they get: none of them resumes the session.

**The check.** A `user.message` such as "please continue" lands in `blocked`. Sent to the API, it would return a 400 whose error names the accepted settle events.

**What passes but does nothing.** `user.interrupt` clears the guard, yet when all threads are paused at the cap the platform accepts and ignores it. The event is never persisted, never shows up in the event list, and ends no open dynamic workflow run, because the budget paused those runs already. A successful response is not evidence that anything was cancelled.

**The error text.** It points to the budget because only a budget update continues the work. Either set the session's budget to a value above the consumed list cost, or remove it with `"budget": null`. Both are updates to the session's budget, so neither goes through this event-sending function.